**Decision Guide: Advice from the Claude Opus 4.8 Build Day Winners**

Each winning team at Anthropic's Claude Opus 4.8 Build Day hackathon (June 2026) offered one piece of advice to other builders. The three apply at different points in a project.

**If you have not started building, map the whole project first.** This advice came from the team behind Tekton, a 3D reconstruction platform for historic buildings. "We built an entire PRD and a Notion board with around 50 tickets, one for each specific task," Austin Burgess said. A PRD is a product requirements document. With the plan set, he broke the build into separate workflows and ran them in parallel.

**If you are unsure which models or technologies to use, let Claude help choose your tools, not just write the code.** The builders of Custom Universe, an engine that turns phone photos into 3D scenes, gave this advice. "A lot of the iteration was looking at which model was giving us the right output, so we used Claude to do a lot of the research," Mauricio Pereira said. They also had Claude build the pipeline that carries objects scanned with Apple's RealityKit into their web app. Opus 4.8 built the project end to end and operated the remote NVIDIA H100 running the model.

**If your first version works but costs a lot, do not settle for it.** Sim Francisco, a synthetic model of San Francisco's population, first made a separate inference call for each of its 10,000 residents, which became costly. "Over time, Claude ran an evolutionary clustering algorithm it created itself," Tejas Prabhune said. The algorithm batched residents into about 300 representative personas. Accuracy against Kalshi, Polymarket and historical results stayed the same, and inference cost fell by 10 to 100 times.